# Memo to the node team: what the sandbox nodes need from you

We run self-hosted Claude Managed Agents on Kubernetes, and its sandbox pods are moving to `closed` or `gateway` egress. Three items live at the node level.

**Host firewall rules.** In those two modes, a sandbox refuses to start if TCP port 53 connects on a cloud provider's DNS address:

| Provider | Address |
| --- | --- |
| Google Cloud | `169.254.169.254` |
| Amazon VPC | `169.254.169.253`, `fd00:ec2::253` |
| Azure | `168.63.129.16` |

Where one of our firewall rules or network policies opens a tested address, please exclude sandboxes from it.

**Node DNS servers.** The same refusal happens if a sandbox reaches NodeLocal DNSCache (`169.254.20.10`) or LocalDNS on AKS (`169.254.10.10`, `169.254.10.11`) on TCP port 53. Turn these off, and remember that NodeLocal DNSCache can answer at the cluster DNS address too. Tell us when it's done, so we can bring any `gke.dns` value in `cma-values.yaml` into line.

**Pings.** Some network plugins let pings past network policies in every mode. We will test with two running sandbox pods where no session has run a command, found with `kubectl -n cma get pods -l anthropic.com/role=sandbox -o wide`. If there aren't two, we will start two sessions of an agent without tools and message each. Should one pod answer the other, every sandbox node needs these rules, now and at each boot:

```bash
iptables -w -t mangle -I PREROUTING 1 -i veth+ -p icmp --icmp-type echo-request -j DROP
ip6tables -w -t mangle -I PREROUTING 1 -i veth+ -p ipv6-icmp --icmpv6-type echo-request -j DROP
```

Check `ip link` before running them. Substitute the pod interfaces' prefix for `veth`. If those interfaces have a `master`, like `cni0` on k3s, that name replaces `veth+` entirely. We will then ping again and expect `100% packet loss`.